# Briefing: Credentials and Initialization for the Zoom Video SDK on Linux

**Origin.** This pattern comes from `video-sdk/linux`, a skill in the partner-built Zoom plugin of Anthropic's knowledge-work-plugins GitHub repository. The skill covers C++ work with the Zoom Video SDK on Linux, from video sessions and raw audio/video capture to screen sharing, recording and real-time communication.

**Credentials.** Session details are kept in `config.json`, which belongs in the `bin/` directory. It has three fields: `session_name`, `token` and `session_psw`, the last being an optional password. The token is a JWT, generated with Zoom Video SDK credentials from marketplace.zoom.us.

```json
{
    "session_name": "your-session-name",
    "token": "your.jwt.token",
    "session_psw": "optional-password"
}
```

**Initialization.** The program enters the SDK namespace with `USING_ZOOM_VIDEO_SDK_NAMESPACE`, obtains an `IZoomVideoSDK*` from `CreateZoomVideoSDKObj()`, fills a `ZoomVideoSDKInitParams`, and passes it to `initialize`, which returns a `ZoomVideoSDKErrors` value.

```cpp
#include "zoom_video_sdk_api.h"
#include "zoom_video_sdk_interface.h"
#include "zoom_video_sdk_delegate_interface.h"

USING_ZOOM_VIDEO_SDK_NAMESPACE

IZoomVideoSDK* video_sdk_obj = CreateZoomVideoSDKObj();

ZoomVideoSDKInitParams init_params;
init_params.domain = "https://zoom.us";
init_params.enableLog = true;
init_params.logFilePrefix = "my_bot";
init_params.videoRawDataMemoryMode = ZoomVideoSDKRawDataMemoryModeHeap;
init_params.shareRawDataMemoryMode = ZoomVideoSDKRawDataMemoryModeHeap;
init_params.audioRawDataMemoryMode = ZoomVideoSDKRawDataMemoryModeHeap;
init_params.enableIndirectRawdata = false;

ZoomVideoSDKErrors err = video_sdk_obj->initialize(init_params);
```

All three raw data memory modes, for video, share and audio, use the heap setting.

**Further reading.** The skill names three outside resources: the official documentation at https://developers.zoom.us/docs/video-sdk/linux/, the API reference at https://marketplacefront.zoom.us/sdk/custom/linux/, and a sample repository at https://github.com/zoom/videosdk-linux-raw-recording-sample.